Two Anthropic organizations belong to the same hotel software group, and one developer checks the access records of both. He wants to be sure that a signed summary for one organization is never accepted as the other's.

Each organization has its own Access Transparency transparency log (beta, read through the Compliance API) with a fixed origin string, `axt.anthropic.com/<your organization UUID>`. A checkpoint, the signed summary of the log, carries the origin as its first line. Check that line first: compare it byte for byte with the origin you derived yourself, and reject a mismatch before doing anything else. In Python:

```python
expected = b"axt.anthropic.com/25f6429a-3293-49bf-afed-cb312911554b"
if checkpoint_bytes.split(b"\n", 1)[0] != expected:
    raise ValueError("wrong origin")
```

Skip trimming and case folding, since the comparison must be exact. Signature verification comes only after this test passes.